Changing a single key of a Claude Managed Agents session's metadata does not require resending the whole map. Give the key a string value to create or overwrite it, or give it null to remove it. A request that leaves the field out keeps the existing entries as they are. These patch rules, unlike the full replacement used for `agent.tools` and `agent.mcp_servers`, apply to the `metadata` body parameter of the beta Update Session endpoint, `POST /v1/sessions/{session_id}`.